**Q: Curious what a Claude-made slide deck for program results looks like. Which chart types does it use?**

Claude Academy's "Visualize program data" use case shows one example, a PowerPoint deck that Claude creates for a health nonprofit's board. It uses three chart types, each for a different measure. Program satisfaction rankings appear as a horizontal bar chart, quarterly participation trends as a line chart, and knowledge gains by program as a clustered column chart. Around those charts, the deck has a title slide and a 2024 overview with key metrics, a top performers showcase with detailed metrics, and a slide of key insights and recommendations. These choices come from that particular example, whose prompt asked for satisfaction rankings, participation trends, knowledge gains by program and key insights.